**Q: Which API do I enable in Google Cloud for Google-managed Claude? Commands, please.**

Enable the Agent Platform API, whose service name is `aiplatform.googleapis.com`. Set the gcloud CLI to your project first, then turn the service on:

```bash
gcloud config set project YOUR-PROJECT-ID
gcloud services enable aiplatform.googleapis.com
```

Put your actual project ID in place of `YOUR-PROJECT-ID`. For Claude on Google Cloud (Google managed), this is done once per project, typically by an admin. The API alone isn't enough to call Claude, because the project also needs a Claude model enabled in Model Garden.